Mei is a contractor advising a game studio on incident tooling. She has a short gap between meetings, no admin rights at the studio, and wants to see an AI on-call setup run end to end before recommending it.

Anthropic's On-Call Kit offers a trial of about 10 minutes with zero connections and zero admin. Mei clones the anthropics/oncall-kit repository anywhere, opens Claude Code in it, and pastes the one instruction from `test-fixtures/RUNBOOK.md`. The whole setup then runs against a fictional team's 48-incident history: mining past incidents, drafting playbooks, the sign-off gates, and a graded validation against an answer key. Nothing real is touched, so stopping there leaves nothing to clean up.

The same fixture doubles as the kit's regression test. After changing a skill, the markdown file that tells Claude how to do one job, she can re-run the fixture and diff against the key.